**Per-agent vaults: possible?**

Claude Managed Agents (beta) scopes vault credentials to the session. You pass `vault_ids` once, at session creation, and they apply to every thread, which is the isolated event stream that each agent runs in. In Python:

```python
session = client.beta.sessions.create(
    agent=lead_agent.id,
    environment_id=environment.id,
    vault_ids=[vault.id],
)
```

When you decide which credentials to include, go through every agent that can work in the session, and cover each MCP server that any of them uses. A server that only a subagent declares still needs its credential supplied here. For example, if a researcher subagent is the only agent with the GitHub MCP server, the session's `vault_ids` are what give the GitHub credential to the researcher's thread.